**Q: Before I approve a file edit in Claude Code, can my screen reader tell me what's changing? And are tables going to be a wall of line characters?**

Both are handled once Claude Code's screen reader mode is on. This opt-in mode, enabled for a session with `claude --ax-screen-reader`, writes diffs as plain text, one line at a time, with `+` in front of added lines and `-` in front of removed ones. That lets you listen to the proposed change in a file edit approval prompt before you answer it. Tables in Claude's replies also lose their box-character grid: they are read out as `Header: value` sentences instead.